**The Claude Tag API: availability, header and actor**

The Claude Tag API is a beta feature open only to Claude Enterprise organizations. Its beta header is `experimental-claude-tag-2026-10-21`. When one of its calls records an Activity Feed event, the event's actor is an `api_actor`, and that actor carries the `apikey_` ID of the organization's Enterprise Admin API key.